**Already federating Kubernetes pods to the Claude API? EKS works alike**

Teams that know Claude API Workload Identity Federation with Kubernetes will recognize the flow on EKS, because the underlying mechanism is shared: the pod receives an OIDC-compatible token through native Kubernetes projection, and the Anthropic SDK picks it up from a file. On top of the general federation prerequisites, the operator needs `kubectl` access, and the EKS cluster must have an IAM OIDC provider enabled. This option, usable only from within a pod, is the EKS projected service-account token path.